An attorney for a logistics company has already weighed a subpoena's breadth, cost and privilege issues. She still has doubts: some requested files never existed, and the papers were handed over in an odd way.

Beyond scope, burden and privilege, the subpoena-triage skill in the litigation-legal plugin of Anthropic's claude-for-legal repository lists four further objection grounds for Claude to check. Confidentiality asks whether a protective order is needed. Duplication asks whether the requester already has the material from another party. Non-possession applies when the company does not have what is requested, and it should be documented with specificity. Improper service is checked against the service requirements of the forum's rule that Claude researched first.

Her two doubts fall under non-possession and improper service, so she should expect to describe exactly what is missing.